Lena, a marine biology researcher, asks an agent in a sandbox to download a public tide dataset for her analysis. The sandbox blocks the request, and she wonders whether the agent is supposed to give up at that point.

In an NVIDIA OpenShell sandbox, such a block shows up as `policy_denied`. The `openshell-policy-advisor` skill, included in the anthropics/claude-quickstarts repository, tells the agent: "do not treat the denial as final if the user task still needs the request."

The condition matters. The instruction applies when the task still depends on the denied request, as Lena's does, since her analysis needs the data. The skill then lays out a route: read `/etc/openshell/skills/policy_advisor.md`, inspect `http://policy.local/v1/policy/current`, submit the narrowest proposal to `http://policy.local/v1/proposals`, wait on it, and retry only after approval with `policy_reloaded: true`.